**`partial_json` in the Python and TypeScript SDKs: truncation in place of errors**

`partial_json` is the tool-input text that the Python and TypeScript Claude SDKs accumulate from a stream. When a tool sets `eager_input_streaming: true`, the server has not validated that text, and the SDKs read it with a tolerant partial-JSON parser. An unescaped quote inside a string closes the string early, and garbage after the readable part is discarded. The usual outcome is a shortened object with no exception, so code cannot treat the absence of an error as evidence that the input is intact.